**TikTok Ads Skills by PaidSync.ai: an overview**

Among the plugins listed in the Claude marketplace is TikTok Ads Skills by PaidSync.ai, a package for people who run advertising through TikTok Ads Manager. It bundles six skills, each aimed at one job: account audit, wasted spend, pixel and Events API check, creative fatigue, campaign build and results recap.

Each job corresponds to a skill with its own identifier:

- account audit: `tiktok-account-audit`
- campaign build: `tiktok-campaign-build`
- creative fatigue: `tiktok-creative-fatigue`
- pixel and Events API check: `tiktok-pixel-events-check`
- results recap: `tiktok-results-recap`
- wasted spend: `tiktok-wasted-spend`

Alongside the six skills, the plugin includes one connector. It appears under the name Paidsync and connects to `mcp.paidsync.ai`.

The connector matters because the plugin offers two ways of working. In the first, the skills work from exports that the user has taken from TikTok Ads Manager. In the second, they work live through the bundled PaidSync connector. The marketplace listing also states that the skills ask for the user's approval before any change.

A complete description of the package therefore has three parts: six skills whose names all begin with `tiktok-`, one connector pointing at `mcp.paidsync.ai`, and a choice between exported data and a live connection.